The sound-effects library at an indie animation studio has a tool server whose certificate the studio's own authority signed. The agent stack runs on Docker Compose, and `.env` has no `SSL_CERT_FILE` line.

To make self-hosted Claude Managed Agents trust this Model Context Protocol (MCP) host, the developer mounts the authority's certificate. He puts `ca.pem` beside `docker-compose.yml`, runs `chmod go+r ca.pem`, and uncomments the mount to `/etc/cma-server/ca.pem`, adding it to the `cma-server` service's own `volumes:` list too if one exists. In `.env` he sets `SSL_CERT_FILE=/etc/cma-server/ca.pem`. Then, from a terminal with no `ANTHROPIC_`, `CMA_`, `SSL_CERT_`, or proxy variables set, and with the stack's original `COMPOSE_FILE` value or `-f` options, he runs:

```bash
docker compose up -d --force-recreate cma-server
```

Had `SSL_CERT_FILE` already been set, he would add the certificate to the file that it names.